**Q: How does the tunnel client get its credential in Claude Enterprise, and how sensitive is it really?**

The credential is a connect token, and it deserves careful handling: any tunnel client that connects with it can receive any request for that MCP tunnel.

An Owner creates it in claude.ai. On the tunnel's page, find **Connect tokens**, click **Create connect token**, type a name, and pick a lifetime under **Expires in**. The value appears a single time, so the Owner has to copy it right then. The Owner should also write down the expiry date so it can be tracked. From there, the token goes to the engineer through the organization's secrets manager.